NTM P/E, the next-twelve-months price-to-earnings ratio, is defined in the S&P Global plugin's earnings-preview-beta report template as the stock price divided by NTM earnings per share (EPS). The template states: "NTM EPS = sum of next 4 quarterly consensus mean EPS estimates." Those estimates are attributed to S&P Capital IQ, and the appendix entry records the call that retrieves them:

```
get_consensus_estimates_from_identifiers(identifier='[TICKER]', period_type='quarterly', num_periods_forward=4)
```